Editors at a trade magazine approve each retry by hand. When Claude refuses a drafting request, the tool stores the token from the refusal and waits for a click, which often comes after lunch. Those late retries fail with a 400 error:

```text
fallback_credit_token: has expired; retry without it
```

The token is part of fallback credit, a Claude Platform beta enabled with `fallback-credit-2026-07-01`, which credits a retry on a fallback model for the part that the first model read from its cache. A token lasts 5 minutes. Once more time has passed, the retry must be sent without it.

The developer has two options that work together. Approvals arriving inside the 5 minutes send the token, and later approvals, or any retry that returns this error, resend the request with the token left off.